At an equipment rental company, Ingrid must automate a process that reserves a machine, charges a deposit, waits for a manager's approval and then schedules delivery. It has many steps, it can take a long time, and it must not lose its place midway.

The AWS Lambda Durable Functions skill, part of the AWS Serverless plugin in the Claude plugin marketplace, is built for resilient, long-running multi-step applications like hers. It offers automatic state persistence, which keeps the application's state as the steps proceed. It supports saga patterns for structuring the sequence of steps. It also supports human-in-the-loop callbacks, which suit the pause for the manager's sign-off. Ingrid can begin with one of the plugin's example prompts, "Build a durable function workflow with retry and checkpoint logic", and the skill activates from context.